A company that offers Claude to its own customers, and sets up an Enterprise Frontier Safeguards (EFS) S3 bucket for one of them, needs the roles to accept only the calls Anthropic makes for that customer. Deploying the CloudFormation stack with that customer's UserProfileId does this, because Anthropic must then pass `anthropic-efs:${OrganizationId}:${UserProfileId}` on each assume-role call. A stack deployed without a UserProfileId expects `anthropic-efs:${OrganizationId}` and accepts calls for the whole Anthropic organization, which can include the company's other customers. The trust policies check this string as `sts:ExternalId`.